**Reporting slow tool progress can break a continue request**

With async tools, sending a `tool_result` marked `status: "running"`, or a follow-up result for the same call, may be more than a stored message thread (Claude API beta) can take. Resend the full conversation with those results in a new create request; it takes any result an unthreaded request would. A later such block may fail even just after that replay, so a repeat isn't proof of a storage problem. A first image or a `compaction` block with a summary can lead to the same 404, `thread_not_found`.